Keeping quality high gets harder when an entire team builds its own AI workflows, because no one person can inspect every result. One answer is to write the standards into the shared skills that the team runs, so they apply whoever does the running, instead of relying on memory or a final review. That is the position Miro's Senior Product Marketing Manager, Kate Hostetler, took when Anthropic interviewed her about Claude Cowork, and it is why she counts shared skills as critical infrastructure for the team.